Does a developer have to turn anything on to keep a long session's history inside the context window? On Claude Platform the answer depends on the product. A Messages API request needs an explicit `compact_20260112` edit (threshold compaction, in beta) before older context gets summarized at a token threshold. One product needs no such opt-in, because its compaction is always on and shrinks the session's conversation history to fit the window. That product is Managed Agents.